A parser for Access Transparency events (`anthropic_access` activities on the Compliance API Activity Feed) should expect some flexibility in how accessed content is identified. The content's identifier, `id`, can be a string or null. The `type` enum holds only `message` at present, but it is extensible, so other resource types may come. The `parent` identifier, for example the ID of the conversation containing a message, is `null` or left out until resources with parents are supported. All three fields sit in the `resource_details` object.